A newly hired IT administrator at a publishing house is handed a ticket: set things up so that the company's stored Claude Platform data is encrypted with the company's own key. The key already exists in Google Cloud KMS, and she needs to know the order of steps.

The feature she is setting up is customer-managed encryption keys (CMEK), which lets eligible Claude Platform organizations encrypt certain data at rest with a key they own in AWS KMS or Google Cloud KMS. Setup has two stages. First, the organization asks its Anthropic account team for access. Second, an admin attaches a key to each workspace, and there are two ways to do that: in the Claude Console or with the Admin API. Because keys are attached workspace by workspace, she repeats the second stage for every workspace that should have one.